**Asking Claude for a verdict in a competitive comparison**

A verdict request is the part of a competitive comparison prompt that tells Claude Cowork to judge rather than list. The wording is "where we win, where they win, and where it's a draw." With those three outcomes named, every row of the comparison has to take a position. Leaving them out invites a neutral feature dump, meaning a list of what each product offers with no call on which side is ahead.